**Q: What does it mean when `claude plugin list` says install records "under names that no version of Claude Code can use" were removed? Did it wipe my plugins?**

Only the unusable entries were dropped. The note `install records under names that no version of Claude Code can use were removed from installed_plugins.json` means at least one record in that file sat under a key that isn't a valid plugin id, so no Claude Code version could do anything with it.

Claude Code copies those records into a file named `installed_plugins.set-aside.<date>.<hash>.json`, whose path the note shows, and removes them from the list. Everything else in `installed_plugins.json` loads normally, so the records stored under valid plugin ids aren't affected by this cleanup.